Stateless interactions, custom API backends, token-based authentication and REST API-based servers all point to one Model Context Protocol (MCP) server type in Claude Code plugins. The token travels in `headers`, as in `"Authorization": "Bearer ${API_TOKEN}"`, and custom headers can sit beside it:

```json
{
  "api-service": {
    "type": "http",
    "url": "https://api.example.com/mcp",
    "headers": {
      "Authorization": "Bearer ${API_TOKEN}",
      "X-Custom-Header": "value"
    }
  }
}
```

Those use cases are the ones that the plugin-dev mcp-integration skill assigns to the HTTP type, selected with `"type": "http"` and a `url`.